**If I run the sandboxes on my own servers, Claude Managed Agents counts as zero data retention, right?**

Hosting the sandbox yourself isn't enough. Claude Managed Agents, which is in beta, has the status "Not eligible" for zero data retention (ZDR). There is a single exception, and it has two parts that must both hold: the Managed Agents deployment is self-hosted, and it falls under Legacy ZDR.

Self-hosted Managed Agents outside Legacy ZDR therefore remains ineligible, and so does Managed Agents that isn't self-hosted. Keep in mind as well that Managed Agents sessions are stateful resources whose transcripts persist until you delete them.